**Linked months ago, but no refresh token was issued**

A product that linked customers before it needed refresh tokens, which obtain new access tokens without asking the customer, can add them without unlinking anyone. Each such customer repeats the original Linked billing approval under their existing user profile, and the request names the scopes `billing:attribution offline_access`. Afterward the back end swaps its stored connection ID for the new one returned by the code exchange. Before any of this, the OAuth app needs **Offline access** turned on under the **Permissions** tab. Claude Platform OAuth, which includes Linked billing, is in beta.